**The `lifecycle[]` filter on List Models**

`lifecycle[]` is an optional query parameter of the Claude API's List Models endpoint, `GET /v1/models`. It takes an array of up to 3 values chosen from `active`, `deprecated` and `retired`, and the response holds models that are in any of the lifecycle stages given. With the parameter omitted, the list contains `active` and `deprecated` models. A `retired` model appears only when the request names `retired` explicitly.

```bash
curl -g "https://api.anthropic.com/v1/models?lifecycle[]=active" \
    -H 'anthropic-version: 2026-10-21' \
    -H "Authorization: Bearer $ANTHROPIC_API_KEY"
```